Since her client already holds a live feed of repository pushes open, Priya, a platform engineer, considers sending tool-list updates and log lines from her MCP server down the same pipe.

The MCP Events extension, as accepted in SEP-3415 (Final, created 2026-10-05), rules that out. An `events/stream` is a logical stream: the sequence of messages tagged with one subscription's ID. It carries only that subscription's `notifications/events/*` messages and is not a general server-to-client channel. On stdio it shares stdout with all other server messages, and the ID in `_meta` marks which messages belong to it.

Her other traffic stays where it was. `notifications/tools/list_changed`, `notifications/resources/updated`, progress and logging continue to use the mechanisms of the core MCP protocol, and the extension leaves them unaffected.